Rafael runs a small on-call agent that watches for production incidents. His first version wrote down the time of the last incident it saw and, after each restart, guessed where to pick up. Some incidents slipped through.

The Model Context Protocol (MCP) Events extension (`io.modelcontextprotocol/events`, in Beta) replaces that guesswork with cursors. A cursor is a position in the event stream that the server defines. It is opaque, so Rafael's client stores it as received and sends it back without interpreting it. Every delivered event carries one.

Cursors give at-least-once delivery, meaning that an event may arrive twice but is not skipped. That guarantee has two conditions: the upstream system must be durable, and the client must resume from the last cursor it received. If Rafael's incident source isn't durable, or if his agent resubscribes without its stored cursor, the guarantee doesn't hold.